Fields such as `amount`, `currency` and `period_to_date_spend` are not at the top level of the example response when the Claude API returns a spend limit increase request. They are nested together with `period`, `actor`, `auto_raise`, `scope`, `source` and `spend_limit_id` inside one object. That object is `spend_summary`, as shown in the example for the beta Get Spend Limit Increase Request endpoint.